**Q: For plugin usage over a date range, is the end date included? And what happens if I leave it off?**

The end date is excluded. On the Claude API's beta `GET /v1/organizations/analytics/plugins` endpoint, `ending_date` (UTC, YYYY-MM-DD) marks the exclusive end of the range, so covering March 1 through March 7 takes this request:

```
GET /v1/organizations/analytics/plugins?starting_date=2026-03-01&ending_date=2026-03-08
```

The parameter is valid only alongside `starting_date`. It can be at most today, and at most 366 days after `starting_date`.

Leave it off and it defaults to today. That default is resolved once, when the first page is served, and the same value is reused for the remaining pages of that pagination sequence, so the window doesn't shift while you page through results.